**Three Answer Patterns Compared: OAuth Migration, Webhooks and Recordings**

"Forum-Derived Top Questions (REST API)" is a troubleshooting file in the rest-api skill of the partner-built Zoom plugin, which lives in Anthropic's knowledge-work-plugins GitHub repository at `partner-built/zoom-plugin/skills/rest-api/troubleshooting/forum-top-questions.md`. It is a checklist of the most common forum questions for Zoom REST API integrations. Three of its topics come with an "answer pattern", a short description of what Claude's reply should contain, and each pattern has two parts.

| Topic | First part of the answer | Second part of the answer |
|---|---|---|
| Moving from the JWT app type to Server-to-Server OAuth | Explain that the Marketplace JWT app type is deprecated for the REST API | Show the token request, and where to store and refresh tokens server-side |
| Webhooks | Recommend event-driven architecture over polling | Show signature/verification steps and typical pitfalls |
| Recordings and transcripts | Use webhooks to trigger downloads | Follow redirects and keep auth headers |

The first parts differ in kind. For migration, Claude begins with a status fact about the platform, the deprecation of the JWT app type. For webhooks, it begins with an architectural recommendation. For recordings, it begins with a concrete trigger, which is the webhook recommendation put to use for downloads.

The second parts all deal with authentication or verification in practice. The migration answer covers obtaining tokens and keeping them on the server, the webhook answer covers signature and verification steps, and the recordings answer covers retaining auth headers as a download passes through redirects.